**I expected `tasks/update` to return the refreshed MCP task, but the response is nearly empty. Where's the new status?**

You get it from a later `tasks/get`. In the example flow of the MCP Tasks Extension proposal SEP-2663 (created 2026-04-27), `tasks/update` is the method a client uses to answer a task's input requests, and the server's reply is only an acknowledgement:

```json
{
  "jsonrpc": "2.0",
  "id": 6,
  "result": {
    "resultType": "complete"
  }
}
```

The server then handles the submitted input asynchronously and moves the task from `"input_required"` back to `"working"`. The acknowledgement in the example holds no task fields, so the client resumes polling `tasks/get` with the same `taskId` and sees the `"working"` status there.